A retail shopping assistant can fall into either of Claude Platform's two offering classifications, promptable or non-promptable, depending on what it returns. End customers describe what they want in their own words. The assistant is non-promptable, for the reason of limited output, if it returns matching listings from the developer's catalog. It is promptable if it returns Claude's unrestricted replies alongside the catalog listings.